**An advisor that is selected but left off the main model's requests**

A Claude Code session can have an advisor model set and still send every main-model request without it. This happens when the advisor ranks lower than the session's main model: the selection is kept, and the advisor is not attached. Claude Code tells you so with a note that names both models. For an Opus 4.8 advisor under a Sonnet 5.5 main model, it reads: "Opus 4.8 is less capable than the current main model (Sonnet 5.5), so the advisor will not activate. Choose a more capable advisor, or switch to a smaller main model."